**`comments_status`: `not_permitted`**

`not_permitted` is one value of `comments_status`, the field in a Claude Compliance API security posture response (`GET /v1/compliance/organizations/{organization_id}/security_posture`) that says whether attestation comments were read. It means that the API key holds neither the `read:compliance_user_data` scope nor the `read:org_audit` scope. As a result, two fields are null on every attestation: `comment`, the text saved with it, and `attested_by`, the person who made it.